PDF forms, Word and PDF documents, HTML and web pages can all be checked for WCAG 2.2 accessibility problems by one part of the Accessfy Accessibility Checker plugin for Claude. That part works through the Accessfy tools, and beyond checking it can obtain proof for a finding, simulate a screen reader, save reports and fix the problems. The marketplace listing names this component `accessfy-audit`.